A platform engineer named Jamal Mwale was asked to size up an add-on before his team adopted it. His manager's question was short: how much can it look at, and how many separate operations does it offer?

The add-on was Miggo, an MCP server for Miggo's public API that is listed in the Claude marketplace. According to that listing, the extension "provides 25 tools to explore and analyze your application security posture." The tools are the named operations it offers, such as `services_search` or `findings_count`. The listing names the areas that posture covers: services, endpoints, vulnerabilities, findings, dependencies and third-party integrations. Jamal could therefore report the count of 25, as the listing states it, and describe the purpose as exploration and analysis of application security.